**Recording that a policy redraft exists**

A paper trail for a redrafted policy comes from a person: the policy owner or the user adds a resolution note to the gap entry with `/regulatory-legal:gaps --close`, after the redraft has been both applied and approved. Drafting alone leaves no mark in the gap tracker, with no closed status, no in-progress status and no edit to `notified`. That hands-off treatment of the tracker is a rule of the `/policy-redraft` skill, in the regulatory-legal plugin of Anthropic's claude-for-legal GitHub repository.